Members who connected Microsoft 365 to Claude successfully can still be blocked later by a Conditional Access policy in their Microsoft Entra tenant. The failure surfaces when Claude calls one of the Microsoft 365 connector's tools. To investigate, an admin reads the details in the error message: a statement that Conditional Access blocked the request, two identifiers that are searchable in Entra (the Trace ID and the Correlation ID), and an AADSTS error code.